**`marshal_as` and `gcnew String` in the basic C++/CLI wrapper**

`msclr::interop::marshal_as<std::wstring>(param)` converts a managed `String^` into a native `std::wstring` in the basic wrapper pattern of the Zoom plugin's UI Integration Guide for Zoom Video SDK Windows (Anthropic's knowledge-work-plugins repository). The wrapper's header includes `<msclr\marshal_cppstd.h>` for string conversion. `gcnew String(result)` works in the other direction, turning a native `const wchar_t*` into a managed string, and the wrapper returns `nullptr` when the native result is null.

```cpp
std::wstring nativeParam = msclr::interop::marshal_as<std::wstring>(param);
m_pNative->doSomething(nativeParam.c_str());
```